# Notebook walkthrough: a first MCP connector call with the Python SDK

This notebook sends one request through the MCP connector, the beta Messages API feature that links Claude to remote Model Context Protocol (MCP) servers.

**Cell 1: create the client.**

```python
client = anthropic.Anthropic()
```

**Cell 2: ask the model about its tools.**

```python
response = client.beta.messages.create(
    model="claude-opus-5-6",
    max_tokens=1000,
    messages=[{"role": "user", "content": "What tools do you have available?"}],
    mcp_servers=[
        {
            "type": "url",
            "url": "https://example-server.modelcontextprotocol.io/sse",
            "name": "example-mcp",
            "authorization_token": "YOUR_TOKEN",
        }
    ],
    tools=[{"type": "mcp_toolset", "mcp_server_name": "example-mcp"}],
    betas=["mcp-client-2025-11-20"],
)

print(response)
```

**About the token.** `YOUR_TOKEN` stands for an OAuth Bearer token, the kind of credential that the connector supports for authenticated servers. Replace it with a real token when the server asks for one. When the server requires no token, delete the `authorization_token` line, because the field is optional.

**About the beta string.** The call goes through `client.beta.messages.create` and lists a version in `betas`. Three version strings exist for this feature:

| String | Role |
| --- | --- |
| `mcp-client-2025-04-04` | The previous version, now deprecated |
| `mcp-client-2025-11-20` | Sent by the basic Python example, as in Cell 2 |
| `mcp-client-2026-11-21` | The beta header named in the feature's metadata |

If you paste code from an older project and see `mcp-client-2025-04-04`, it targets the deprecated version.

**About data retention.** Zero data retention (ZDR) is not available for the MCP connector. Data from a request such as the one in Cell 2 is retained according to the standard policy.